"Who did they actually talk to, and when?" a procurement analyst at a hospital supplier asks after a colleague forwards him figures on time saved by an AI coding tool.

The figures come from the IDC Business Value Solution Brief for Claude Code, a study sponsored by Anthropic, and they rest on interviews. IDC spoke with engineering leaders at four U.S. organizations, companies in financial services, manufacturing, healthcare, and professional services. The questions covered how they use the coding agent Claude Code, where in the software development life cycle they see the most value, and how it affects the future of their teams' work. Timing matters for his reading of the results: the interviews took place in Q1 and early Q2 of 2026, a point at which most of the organizations were only months into broad production use.